To slow down before Zoom starts answering with HTTP 429, a client can watch the rate-limit headers on every response: `X-RateLimit-Remaining`, `X-RateLimit-Limit`, `X-RateLimit-Category` and `X-RateLimit-Type`. Once the remaining count drops below a tenth of the limit, it waits 1000 ms:

```javascript
if (remaining < limit * 0.1) {  // Less than 10% remaining
  console.warn('Approaching rate limit - throttling requests');
  await sleep(1000);  // Slow down
}
```

Here `remaining` and `limit` are the integer values of the first two headers. This proactive throttling appears as the function `callAPIWithMonitoring` in the rate-limits reference of the Zoom plugin, which lives at partner-built/zoom-plugin in Anthropic's knowledge-work-plugins repository.